An October 1, 2026 update to Claude Platform let three more models be used with a feature that was in research preview at the time. Developers working with Claude Fable 5.1, Claude Opus 5.5, or Claude Sonnet 5.5 were the ones who gained support, and the feature in question was Dreams.